# Troubleshooting: Code in Claude Desktop behaves differently after the December 8–9, 2026 updates

**Claude asks before `mv` although Accept edits mode is on.**
Claude Desktop v18.57950.2 (2026-12-09) changed Accept edits mode to ask before it runs `mv`. The question is skipped when an allow rule, such as `Bash(mv *)`, approves the command.

**A saved Bash command on Windows now has too many backslashes.**
Version 18.57950.2 changed Bash commands on Windows to keep double backslashes as written. Check the saved commands and skills in which backslashes were doubled.

**A sandboxed command can't use a saved SSH or cloud login.**
This applies to third-party (3P) deployments where Claude Code's own settings turn on the sandbox. From v18.57950.2, sandboxed commands in the Code tab could no longer read those logins. To keep access, set two values in Claude Code's managed settings: `sandbox.credentials.preset` to `"none"` and `parentSettingsBehavior` to `"merge"`.

**The session says that a plugin's local server didn't start.**
Claude Desktop v18.57950.1 (2026-12-08) changed plugins in Code sessions: where the organization turns off local MCP servers, most plugins' local servers don't start, and the session reports it. Look for any hook that checks actions through such a server, because those hooks needed to be changed before the update.

**New files vanished after choosing Discard during a branch switch.**
Look in the Trash. Version 18.57950.1 changed Discard, when switching branches, to move new files there. Earlier versions deleted them.